A veterinary practice manager wants Claude to chart her clinic's patient admission procedure. Her first attempt is to copy the text out of the PDF a page at a time and paste it into the message, which is slow and tedious.

She can give Claude the whole file instead, in either of two ways:

1. Click the (+) button in the chat bar and browse through her files to select the document.
2. Drag the file and drop it into the chat box area.

Both methods upload the file to the conversation. With the admission procedure attached, she writes her request for a flowchart, and Claude works from the document to identify its structure, decision points and flow logic.